Generic advice is what AI produces when it lacks quality data, according to one plugin listing in the Claude marketplace on claude.com. The listing that argues this belongs to OpenSEO, a plugin for search engine optimization (SEO). The claim comes from OpenSEO's own description, which also says the plugin connects with integrations like Google Search Console and Google Analytics.